**Q: Which metrics does Adspirer report?**

The Adspirer Ads & Performance Marketing Agent, a Claude marketplace plugin, shows eight metrics side by side across channels, according to its listing: blended ROAS (return on ad spend), CPA (cost per acquisition), CPC (cost per click), CTR (click-through rate), conversion rate, impression share, ACoS (advertising cost of sales) and TACoS (total advertising cost of sales). Beyond the ad platforms, it reads three other tools alongside them: Google Analytics (GA4), Search Console and Tag Manager. The listing groups these capabilities under reporting, analytics and attribution.